**Q: A coworker told me the RAG part of Claude Academy's Vertex AI course is only about embeddings. I need keyword-style search and reranking too. Should I skip it?**

Don't skip it, because your coworker's description is too narrow. In "Claude with Google Cloud's Vertex AI" on Claude Academy, the "Retrieval Augmented Generation" (RAG) section does have a lesson on text embeddings, but that is one lesson among several. It also covers text chunking strategies, the full RAG flow and implementing that flow. The two topics you need have their own lessons, "BM25 lexical search" and "Reranking results". The section also includes a multi-index RAG pipeline and contextual retrieval, and it ends with a quiz.